No external dependencies are needed for this project status page, since every style is embedded inline in one self-contained HTML page. Readers can view it in light or dark mode, and its layout is fully responsive. These properties describe the page generated by Project Artifact, a plugin listed in the Claude plugin marketplace that publishes to claude.ai.